**Q: Building a Claude Code mod. Any layout options for wide content or long text?**

Claude Code 2.1.326 added three properties for mods, split across two components. A mod's `Box` accepts `overflowX="scroll"`, and its `Text` accepts `maxLines` and `wrap="clip"`. Keep track of which goes where: the horizontal overflow setting belongs on `Box`, while the line limit and the clip wrapping mode belong on `Text`. All three are available from version 2.1.326.